# Troubleshooting Inference hooks: verdicts that are missing or not applied

These entries concern Inference hooks in Claude Enterprise, where Anthropic asks your AI security server (your organization's or vendor's HTTPS service) to allow or deny governed requests.

**Requests are blocked, or pass uninspected, although the server sent no verdict.**
Three conditions hand the decision to your organization's failure handling setting: the server can't be reached, it answers with an error, or it replies too late. That setting either blocks the request or lets it proceed without inspection. For lateness, compare your response times with the verdict timeout, which is 5 seconds unless your organization configured another value. Check too that the server returns a proper JSON verdict: `{"action": "allow"}` to proceed, or a `deny` that carries the user-facing reason in `deny_reason`.

**The server has stopped receiving calls.**
The circuit breaker may have tripped. It does so after sustained failures attributable to your server. While it is tripped, Anthropic no longer contacts the server, and every request gets the failure handling outcome. An automatic reset is possible when your server returns verdicts again.

**The server denies content, yet nobody is blocked.**
See whether shadow mode is on. It observes verdicts on live traffic and takes no action on them.

**Only part of the traffic arrives.**
A rollout percentage limits inspection to a chosen fraction of requests, and exclusions exempt certain members.

**A member who should be exempt is still checked.**
An exclusion requires two things of a member: being set to **Custom roles**, and being assigned a role chosen for exclusion. Someone who meets just one of them is not exempt.